Ten categories of assessment are offered to protocol writers describing safety monitoring, each to be used only where it applies to the trial. Physical examination, vital signs, electrocardiograms (EKGs) and radiographic or other imaging open the list. Next come biological specimen collection with laboratory evaluations, and special assays or procedures. The last four are counseling (dietary or activity considerations included), study intervention adherence, patient-reported outcome questionnaires or instruments like a daily diary, and adverse events. The list appears in Section 8.2 of the protocol template bundled with the clinical-trial-protocol skill in Anthropic's anthropics/healthcare repository.